`disableAllHooks`, set in a host's Claude Code managed settings, turns off the `WorktreeCreate` hook for that one host. The hook is what Claude Desktop 18.57950.1 or later runs by default on a Linux host to create the folder for an SSH remote session with **Worktree** turned on. New managed settings can replace Claude Desktop's policy, including the sandbox, so follow the procedure "Add a key to Claude Code managed settings". The key also stops the hooks in that host's managed settings.